# Code review: connector request blocks in the Anthropic Go SDK

A pull request added a connector request block through the beta resource `client.Beta.Organization.ConnectorRequestBlocks` of the Anthropic Go SDK. The submitted line was:

```go
block, err := client.Beta.Organization.ConnectorRequestBlocks.New(ctx, connectorID, body) // wrong
```

**Comment 1: the method does not exist.** `ConnectorRequestBlocks` offers neither `New` nor `Update`. A block is written with `Set`, which takes `anthropic.BetaOrganizationConnectorRequestBlockSetParams`, posts to /v1/organizations/connector_request_blocks/{directory_connector_id}, and returns `*anthropic.BetaConnectorRequestBlock`.

**Comment 2: check the identifier.** The variable `connectorID` matches what `Connectors.Get` and `Connectors.RBACRoles.List` expect, the `connector_id` path parameter. Single-item methods on `ConnectorRequestBlocks`, like those on `ConnectorRequests`, fill `directory_connector_id` from a `directoryConnectorID` argument. Both arguments are plain strings, so the compiler cannot catch a swap.

**Comment 3: include reading and removal.** `Get` fetches one block with GET on the same path and returns `*anthropic.BetaConnectorRequestBlock`. `Delete` removes it with DELETE on that path and returns a different type, `*anthropic.BetaDeletedConnectorRequestBlock`. To retrieve the collection, `List` takes `anthropic.BetaOrganizationConnectorRequestBlockListParams`, calls GET /v1/organizations/connector_request_blocks, and returns `*pagination.PageCursor[anthropic.BetaConnectorRequestBlock]`.

The revised calls:

```go
// setBody:    anthropic.BetaOrganizationConnectorRequestBlockSetParams
// getParams:  anthropic.BetaOrganizationConnectorRequestBlockGetParams
// deleteBody: anthropic.BetaOrganizationConnectorRequestBlockDeleteParams
block, err := client.Beta.Organization.ConnectorRequestBlocks.Set(ctx, directoryConnectorID, setBody)

current, err := client.Beta.Organization.ConnectorRequestBlocks.Get(ctx, directoryConnectorID, getParams)

deleted, err := client.Beta.Organization.ConnectorRequestBlocks.Delete(ctx, directoryConnectorID, deleteBody)
```

Each call returns an error as its second value, and the reviewer asked for `err` to be checked after every one before merging.